Three kinds of prompting questions come up with current Claude models such as Claude Haiku 4.5 or Claude 4.6 and later. What does my particular model do differently? Model-specific guidance answers that. What works for output, tools, thinking or agents in general? That falls under general techniques. What must change in a prompt built for an older generation? See migration considerations. Together these parts form Anthropic's "Prompting best practices."